**I'm scripting project tags for our Claude Enterprise org and want a `cost_code` category. Do I just send the new name when I tag the first project?**

The category has to exist first. That category is called a tag key, and an organization owner creates it in claude.ai. The place to do so is the tags page under **Organization settings**, at https://claude.ai/admin-settings/tags, where tag keys are labeled as tags.

After the owner has created `cost_code`, your script takes over: it sets each project's value, such as `CC-4410`, through the Admin API. Project tags are in beta. Ask an owner for the tag keys you need before running your script.